**Q: Global instructions only affect Cowork sessions and live in the Cowork settings, don't they? My app changed recently and I'm not sure anymore.**

That describes the setup where chat and Claude Cowork are separate choices in the message box. In the new Claude experience, which combines them, Global instructions (your standing directions to Claude) are part of Instructions for Claude. Look in Settings > Your Claude, or Settings > Account if you have the older Settings layout. Their scope is wider too: they apply to every conversation.

You have the new experience if the message box no longer shows "Chat" and "Cowork." It's rolling out to Pro, Max, and Ultra plans. On Team plans (in beta) and Enterprise plans, it's available where Chat and Cowork unified is turned on.